# How to write and run a TypeScript agent with the Claude Agent SDK

These steps build an agent that reviews a file named `utils.py` and fixes its crashing bugs, using the Claude Agent SDK for TypeScript. They assume that the `@anthropic-ai/claude-agent-sdk` package and tsx, a tool that runs TypeScript files directly, are installed.

**1. Choose the file name.** Call the script `agent.ts`. The exception is an existing project that uses CommonJS, where the name should be `agent.mts`.

**2. Write the loop.** Import `query`, the SDK's main entry point. It creates the agentic loop and returns an async iterator, which TypeScript consumes with `for await` to receive messages while Claude works.

```typescript
import { query } from "@anthropic-ai/claude-agent-sdk";

for await (const message of query({
  prompt: "Review utils.py for bugs that would cause crashes. Fix any issues you find.",
  options: {
    allowedTools: ["Read", "Glob"],
    permissionMode: "acceptEdits"
  }
})) {
  if (message.type === "assistant" && message.message?.content) {
    for (const block of message.message.content) {
      if ("text" in block) {
        console.log(block.text);
      } else if ("name" in block) {
        console.log(`Tool: ${block.name}`);
      }
    }
  } else if (message.type === "result") {
    console.log(`Done: ${message.subtype}`);
  }
}
```

**3. Read the filter.** Messages are told apart by their `type` field. An `"assistant"` message keeps its blocks one level down, in `message.message.content`. The test `"text" in block` finds Claude's reasoning, and `"name" in block` finds the name of a tool that is being called. A message of type `"result"` reports the final result, and the script logs its `subtype`.

**4. Run it.** The command follows the file name from step 1:

```bash
npx tsx agent.ts
```

For the CommonJS case, run `npx tsx agent.mts` instead.